**Which header can be left off when listing organizations**

A request for the organizations under a parent organization, made through the Claude API's Compliance API, can be sent without the API key header. The example call for `GET /v1/compliance/organizations` does this, passing a compliance API key as a bearer token in `Authorization`. The header that may be omitted is `x-api-key`, an optional string. The endpoint's other header, which has no optional marking, is the string `anthropic-version`, set to `2026-10-21` in that example.